**Is there somewhere I can see what the data-context-extractor skill actually produces before I try it?**

Yes. The `data-context-extractor` skill, part of the `data` plugin in Anthropic's GitHub repository anthropics/knowledge-work-plugins, includes a file for this purpose: `references/example-output.md`. Its full path is `data/skills/data-context-extractor/references/example-output.md`. The file shows what a generated skill looks like after the bootstrap process has run.

The example is built around "ShopCo", a fictional e-commerce company that uses Snowflake. It prints a sample `SKILL.md` named `shopco-data-analyst` and a sample `references/orders.md` describing an orders table. Because ShopCo is invented, the table names and business definitions in the file illustrate the format and do not describe a real company.